Before his team adds anything to Claude, an engineering lead named Rafael likes to write down what comes with it and which outside address it talks to. A colleague has asked to use a marketplace plugin for putting a prototype online, so Rafael needs those details for his notes.

The plugin is CMO Studio, and its Claude marketplace listing shows two items under "What's included". The first is Cmo Studio, a connector, meaning the part that links to an outside service; it connects to studio.cmopartners.co. The second is a component named cmo-studio, in lowercase with a hyphen, whose description says to use it when the user wants to put an app, website or bot online or asks where to host it. Because the names are so similar, Rafael records them separately: CMO Studio is the plugin, Cmo Studio is the connector, and cmo-studio is the other component.